**The `@beta_tool` code pattern**

`@beta_tool` is imported from the `anthropic` package of the Anthropic Python SDK and placed above a function that has a docstring. The decorated functions are then gathered in a plain Python list. The Claude Cookbook recipe "Automatic context compaction" (November 24, 2025) follows this pattern for its support ticket tools. The list below is shortened to one entry, while the recipe's full list holds seven functions.

```python
from anthropic import beta_tool

@beta_tool
def get_next_ticket() -> dict:
    """Retrieve the next unprocessed support ticket from the queue."""
    ...

tools = [get_next_ticket]
```